**Q: Is MDM the only way to push the Foundry gateway URL to Claude Desktop on 3P? I assumed it was.**

MDM is one option among several. `inferenceFoundryBaseUrl`, the key that holds the base URL of your gateway in front of Microsoft Foundry, can be set in an MDM profile, in the local configuration file, or from a bootstrap server.

Bootstrap delivery has conditions. The key requires user consent there: the value applies only after the user approves it, unless machine-scoped device management set that server's address, and `trustBootstrapDelivery` overrides that default. The URL must also share the origin of `bootstrapUrl`, or Claude Desktop drops it, unless `bootstrapOidc` is set. A value in an MDM profile or the local configuration file needs no approval.